**What to export before deleting a project in the new projects experience**

*Before I delete a Claude Enterprise project with `is_coordinated: true` through the Compliance API, I'm downloading its attachments. Is there anything else worth saving?*

There are three sources, and attachments are only one. Export what you must keep from the project's sessions, from its attachments, and from the chats of the project's owner. To find the owner's chats, call List chats with the owner's ID in `user_ids[]` and no `project_ids[]`, because the chats that the delete affects can sit in any project or none:

```
GET /v1/compliance/apps/chats?user_ids[]={user_id}
```

The session list has a gap to plan for. It can leave out some older sessions, and the delete can still remove those.